Because a lead agent cannot move on to other work while its launch call is still pending, a coding agent built on Claude Fable 5.1 should have the subagent-starting tool return immediately. The subagent's output then has to arrive some other way, since it is not ready at launch time. After the subagent has finished, its result goes back to the lead, the agent that delegated the work, in a later `user` message.